The BlenderMCP tab in Blender's preferences is where the connection for Claude's Blender connector is started. Open your Blender project, go to Edit > Preferences > Add-ons, find the BlenderMCP tab, and enable it or click 'start MCP server'. MCP is the Model Context Protocol, on which the connector is built. This step comes after the one-time setup in Claude Desktop and Blender, and it is repeated each time you work.